**Okay, so I'd like one user turn that holds both a PDF and my instruction to summarize it. I've only ever used `.addUserMessage("...")` in the Claude Java SDK. How do I mix the two?**

Switch to `.addUserMessageOfContentBlockParams(...)`, which takes a list of content blocks for a single user message. Each item is a `ContentBlockParam`. Wrap the document with `ContentBlockParam.ofDocument()` and the instruction with `ContentBlockParam.ofText()`:

```java
import com.anthropic.models.messages.DocumentBlockParam;
import com.anthropic.models.messages.ContentBlockParam;
import com.anthropic.models.messages.TextBlockParam;

DocumentBlockParam doc = DocumentBlockParam.builder()
    .source(Base64PdfSource.builder().data(base64String).build())
    .build();

MessageCreateParams params = MessageCreateParams.builder()
    .model("claude-opus-5-6")
    .maxTokens(16000L)
    .addUserMessageOfContentBlockParams(List.of(
        ContentBlockParam.ofDocument(doc),
        ContentBlockParam.ofText(TextBlockParam.builder().text("Summarize this").build())))
    .build();
```

The text is built as a `TextBlockParam` first, then wrapped, just as the `DocumentBlockParam` is.